**"Recap your ad performance" (Claude Academy use case)**

"Recap your ad performance" is a Claude Academy use case for marketers, carried out in Claude Cowork and listed at about 10 minutes. The workflow takes a campaign's advertising data and turns it into five outputs: a performance summary, a recommendation on what to improve, a recap deck, a digest posted to Slack, and a shared artifact that can be refreshed from the underlying data. It is filed under Marketing.